`onFailure` is a field on a Claude Code command hook, and it requires Claude Code 2.1.295 or later. Given the value `"block"`, Claude Code blocks the tool call when the hook's script can't start, times out, or exits with an unexpected code. The example applies it to a `PreToolUse` hook, which runs before the call, that gates the `release` tool on every MCP server.

```json
{
  "hooks": {
    "PreToolUse": [
      {
        "matcher": "^mcp__.*__release$",
        "hooks": [
          { "type": "command",
            "command": "/opt/example-corp/claude-hooks/release-gate.sh",
            "args": [],
            "onFailure": "block" }
        ]
      }
    ]
  }
}
```